**Q: The PR review example for the Claude Code Base Action just lets Claude run any git command, doesn't it?**

No. Other snippets in the action's README allow `Bash(git:*)`, but the PR code review example names two specific Bash commands instead:

```yaml
claude_args: '--allowedTools "Bash(git diff --name-only HEAD~1),Bash(git diff HEAD~1),Read,Glob,Grep,Write"'
```

The `--allowedTools` flag, passed to the Claude CLI through `claude_args`, lists the tools being allowed. Its Bash entries here are `git diff --name-only HEAD~1` and `git diff HEAD~1`, each written out in full. The list also includes four other tools: `Read`, `Glob`, `Grep` and `Write`.